**Telling a schema change from a value change in a plant profile**

A plant's stored setup can change in two ways: a value can be edited, or the schema that holds the values can itself change. Claude for Manufacturing, a plugin in the anthropics/claude-plugins-official repository, tracks only the second kind with a version number. Under the config profile contract in the onboarding skill's `config-profile.md`, a schema change raises that number and a changed value does not. The field carrying it sits in the `## Plant context` block and is named `Profile version`.

```markdown
- **Profile version:** 2
```